**`tool_use_result` caps for MCP tools**

`tool_use_result` for MCP (Model Context Protocol) tools received size caps in version 0.3.295 of the TypeScript Claude Agent SDK. A result `_meta` over 1,048,576 JSON characters was left off, except for SDK-server tools, and so was text blocks' `_meta` totalling over 65,536. When a long result was saved to a file, or cut because it could not be, text kept past 500,000 characters was dropped with a note of how much. For MCP Apps tools, `structuredContent` or `_meta` over 8,388,608 JSON characters was left off.